**Q: What workload pushed Jared Sires at Anthropic to start automating his email?**

His account list had grown past what his inbox time could cover. While Sires was an account executive at Anthropic, his book grew quickly to 600 or 700 accounts, and he had 10 to 15 customer calls a day. He ended up at his desk answering customer emails until 9 or 10 p.m. every night. In Anthropic's June 5, 2026 article about him, he said: "It was almost impossible to manage my inbox. And doing outbound on top of that, you don't really know where to focus." That workload led him to turn to Claude Code for help.